**Where Claude Tag posts answers about an account**

Claude Tag replies in the thread when someone asks it about the state of a deal or an account. Claude Tag is Claude added to a team channel as @Claude, and for these questions the channel needs a CRM connection. Because the reply lands in the thread, each person working on the account sees one shared answer about where things stand.